**Q: I've been looking through the Sana from Workday plugin for Claude. I figure `workday-agent-dialogue` is the skill that picks which Workday agent to talk to. Yes?**

No, the choice has been made by then. The `workday-agent-dialogue` skill in Sana from Workday is used after Workday routing has already selected an agent and before the message to that agent is sent. Its description gives Claude two instructions for that moment. The first is to batch related parts into one message, so a request with several connected pieces reaches the agent together. The second is to confirm an agent write with the user.